The Zapier for Sales plugin on the Claude marketplace includes six named components: call-logging, lead-lookup, meeting-booked, new-lead-follow-up, proposal-tracking and sales-setup. Each of the six carries out one kind of sales work through Zapier. The plugin's listing also shows one further component, SessionStart, which runs when a session starts.